`"dontAsk"` is a Claude Agent SDK permission mode that denies tool calls that would show a permission prompt. Two qualifications apply: a mod you installed can still approve some of those calls, and most calls that match an allow rule still run. The mode is meant for headless agents with nobody to approve calls. It is a value of `permissionMode` in TypeScript and of `permission_mode` in Python.

```python
options = ClaudeAgentOptions(permission_mode="dontAsk")
```